`anthropic_beta_skills` is a data source in the Anthropic Terraform provider, which installs from the Terraform Registry address `anthropics/anthropic`. It lists skills and exposes the result through `items`, a read-only attribute that holds a list of objects, one per skill. The provider is public beta software, and Anthropic warns that continued development may bring breaking changes that require updates to a configuration.

```hcl
data "anthropic_beta_skills" "all" {}

output "skills" {
  value = data.anthropic_beta_skills.all.items
}
```